**My workload isn't deployed yet, so I have no token to decode. Can I still fill in `sub` for the Anthropic federation rule?**

Yes. In a Google identity token, `sub` is the service account's numeric unique ID, and gcloud can print it directly from the account:

```bash
gcloud iam service-accounts describe inference-worker@my-project.iam.gserviceaccount.com --format='value(uniqueId)'
```

Swap in your own service account address. The number that comes back belongs in `match.claims.sub` of the Workload Identity Federation rule for the Claude API. It is written as a quoted string even though it is all digits:

```json
"claims": {
  "sub": "104892101234567890123",
  "email": "inference-worker@my-project.iam.gserviceaccount.com"
}
```

Use the complete ID for an exact match, and keep `email` beside it so that both the stable ID and the readable address must agree.